**Q: Which HubSpot endpoints does canva-creator use to set up a campaign and check what's queued?**

The canva-creator skill in Anthropic's small-business plugin (anthropics/knowledge-work-plugins) opens Stage 5, HubSpot staging, by creating the campaign:

```
POST /marketing/v3/campaigns
```

That call uses the campaign name and the start and end dates from the posting calendar. After staging the social posts, the skill confirms the queue:

```
GET /marketing/v3/social/posts?status=SCHEDULED
```

It then shows the owner the resulting list and provides a direct link to the HubSpot campaign view. Social staging requires Marketing Hub Professional; Starter or Free accounts get a CSV export instead.